On Monday mornings, a brand manager at a furniture company wants three answers before her team meeting: how visible the brand is, where it is being cited, and how much AI bots are visiting. Her company keeps this data in Profound, and she would like to ask for it while she is already working in Claude.

The Claude marketplace lists a plugin named Profound for this purpose. Its tagline reads "Pull Profound Visibility, Citation, & AI Bot Visit Data," and its description says it gives access to "all of your Profound data: visibility, citations, and AI bot traffic directly from Claude." Those three categories match her three questions. To set it up, she opens the listing at claude.com/marketplace/plugins/profound and selects "Add to Claude."